Notifications in the Model Context Protocol (MCP) carry real-time updates between servers and clients. Each one travels as a JSON-RPC 2.0 notification message, which means that the sender expects no response. A typical case is a change in a server's tools, the executable functions that an AI application can invoke. When new functionality becomes available or an existing tool is modified, the server can send a tool update notification to connected clients. In protocol version `2026-07-28`, a client receives change notifications only after opting in through a `subscriptions/listen` stream.